**Code Style and Environment templates (claude-md-improver)**

Code Style and Environment are CLAUDE.md sections defined in the templates of the claude-md-improver skill, part of Anthropic's claude-md-management plugin. Code Style documents coding conventions specific to the project, and one placeholder line is reserved for a preference over an alternative. Environment lists the required environment variables with the purpose of each, followed by setup steps.

```markdown
## Code Style

- <convention>
- <convention>
- <preference over alternative>
```

```markdown
## Environment

Required:
- `<VAR_NAME>` - <purpose>
- `<VAR_NAME>` - <purpose>

Setup:
- <setup step>
```